Footnotes at 8-9 pt in italic are the smallest text in a typical pitch deck slide's size scale. Inside a table, body cells run at 9-11 pt regular and the headers above them at 10-12 pt bold. All three ranges are starting points that give way to what the deck's template specifies. They are recorded in `formatting-standards.md`, the PowerPoint formatting reference in the pitch-deck skill of Anthropic's Pitch Agent plugin.